**An older Claude Cowork artifact that runs but can't be edited in place**

If an artifact you made in Claude Cowork still works yet won't let you edit it in place, check when it was created. Anything built in Cowork before August 19, 2026 behaves this way, and Claude calls these live artifacts. They differ from legacy artifacts, the name for those made in a chat before September 16, 2026.